**History-editing 400: the two immediate recoveries side by side**

The history-editing 400 rejects a resent thinking block after the system prompt, tools or an earlier message changed, on models including Claude Opus 5.6 and Claude Fable 5.2. The Claude API leaves two ways to get the request through:

1. Strip the affected thinking blocks from the history and retry once.
2. Resend with the beta header and this setting:

```
anthropic-beta: thinking-binding-controls-2026-08-01
thinking.block_binding.prefix_mismatch_behavior: "drop_block"
```

Neither removes the cause. After either one, fix the harness, the code that assembles requests, so that it stops changing history.